**`ContextualVectorDB.situate_context`**

`ContextualVectorDB.situate_context(doc, chunk)` is the method that asks Claude for a chunk's context in the Claude Cookbook tutorial "Enhancing RAG with Contextual Retrieval", dated September 13, 2024. Using the Anthropic Python SDK, it calls `messages.create` with `max_tokens=1000`, `temperature=0.0` and the beta header `prompt-caching-2024-07-31`, passed through `extra_headers`. These settings reflect the tutorial as written on that date. The method returns two values, the generated text and the usage object.

```python
response = self.anthropic_client.messages.create(
    model=MODEL_NAME,
    max_tokens=1000,
    temperature=0.0,
    messages=[...],  # cached document block, then chunk block
    extra_headers={"anthropic-beta": "prompt-caching-2024-07-31"},
)
return response.content[0].text, response.usage
```